A fund's treasury team follows why margin changed from one day to the next, how brokers' financing terms compare, and what balances are held across banks, brokers, and wallets. It also issues a daily cash note. Explaining the margin moves, comparing the terms, tracking the balances, and drafting the note are the jobs that Anthropic's guide "The AI investment firm" gives to Claude in treasury.